No account is required, and nothing is written or modified, when Claude uses the 13 tools of one literature search connector on the Claude marketplace. The listing applies both points to the whole tool set, from search_lacuna to get_paper, describing the tools as read-only and as accessible without an account. The connector in question is Lacuna Research, which covers machine learning and AI papers.